**Which terms cover an app that links customers?**

Two sets of terms apply to a developer who links and bills customers through OAuth on Claude Platform: the Service Specific Terms, and the developer's own agreement with Anthropic, such as the Commercial Terms of Service. The software supplied under them is prerelease, so a parameter, endpoint or behavior in use today may differ later in the beta, and production use might not be appropriate. Claude Platform OAuth carries the label Beta Service.